**Q: How do I archive a federation issuer via the Claude platform API?**

Call Archive Federation Issuer, which in the Claude platform's beta organization API is a **POST** to the issuer's path with `/archive` appended:

```
POST /v1/organizations/federation_issuers/{federation_issuer_id}/archive
```

Replace `{federation_issuer_id}` with the identifier of the issuer. The `/archive` suffix matters, because a **POST** to the same path without it is Update Federation Issuer, a different operation. Archiving requires an OAuth access token with the `org:admin` scope, from `ant auth login --scope org:admin` or a workload identity federation rule; Admin API keys are not accepted.